**Does the platform retry refusals for me?**

The answer depends on where the app sends its Claude requests. Traffic that goes to Claude Models on Google Cloud (Anthropic managed) can have a refused request retried on another model within one Messages API call, and so can traffic that goes to the Claude API. Both offer the capability in beta. Its name is server-side fallback. If an app's platform isn't listed as available for it, the app uses client-side fallback instead.